"Hosted on Anthropic" is the deployment type that the user profile setup for Claude in Microsoft Foundry describes. Those steps are creating the profiles in a Claude API organization, linking the organization that holds the Foundry resource, and sending the ID in the `anthropic-user-profile-id` header to attribute requests to end customers. They are not written for deployments hosted on Azure. With an Azure-hosted deployment, contact your Anthropic account team before you send user profile IDs.